**The PlanetScale plugin for Claude: two components**

The PlanetScale plugin in the Claude marketplace has two parts. One gives Claude access to a user's PlanetScale account and data. The other supplies knowledge about working with databases.

The first part is an MCP server. MCP stands for Model Context Protocol, a way of connecting Claude to outside systems. PlanetScale's server is authenticated and hosted, and it links Claude directly to the user's PlanetScale organizations, databases, branches, schema and Insights data. Insights is the PlanetScale feature through which the plugin surfaces slow queries.

Through this connection, a user working in Claude Code can do four kinds of things without leaving that environment:

1. Browse organizations, databases, branches and schema.
2. Run queries against their own data.
3. Surface slow queries through PlanetScale Insights.
4. Retrieve organizational and account information.

The second part is a set of expert database skills. They cover four technologies: MySQL, PostgreSQL, Vitess and Neki. Neki is the name of PlanetScale's sharded Postgres offering.

The two parts serve different requests. A question about which branches a database has depends on the MCP server, since the answer lives in the user's PlanetScale account. A question about good practice in MySQL or Vitess falls within the subjects of the database skills that ship in the same plugin.